**Choosing which file to download in the Claude API**

To tell the Claude API which file's content to send back, a caller places the File's ID, as a string, in the URL between `/v1/files/` and `/content`. That segment of the path is the `file_id` parameter, and the Download File method (`GET /v1/files/{file_id}/content`) has no other path parameter. The ID must belong to a file that a tool generated, because other files cannot be downloaded.